To have one team's new Claude conversations begin on that team's default model each time, instead of on whatever a member picked last, an Enterprise admin works in the custom role editor. The role needs its own default model first, chosen on the Models tab. After that, the admin flips the role-level switch labeled "Always start with the default model and effort level" and finishes with "Save role."